Domains, DNS, DNSSEC, SSL, email forwarding, the Porkbun marketplace, static hosting and webhooks are the eight areas that one Claude plugin lets an assistant register or manage. All of that work goes through the official Porkbun API. The plugin that covers these areas is called Porkbun, and users find it in the Claude marketplace.